Reading an MCP Apps UI resource by URI continues to work in Claude Code 2.1.281, even though such a resource no longer turns up when browsing. Neither the @-mention suggestions nor the resource list tool shows it from that version on. These two surfaces make up what the Claude Code changelog calls MCP resource lists, and the release changed them to pass over MCP Apps UI resources.